Each morning a graduate student restarts the agent that is writing her data-analysis tool, and each morning she has to explain again what was finished the day before.

The agent-maintained handoff in anthropics/cwc-long-running-agents addresses two causes. A fresh session has no memory of what the previous one did, and when a long session fills its context window, Claude Code summarizes the history, which loses detail. So the agent keeps the record itself. It scopes each session to one feature. It writes to a structured `PROGRESS.md` as it works and re-reads that file first thing on every restart. It also runs `git add` and commits at meaningful checkpoints, which makes `git log` a second record.

These habits are a convention set in `CLAUDE.md`. The hook `commit-on-stop.sh` is the backstop: it catches whatever is still uncommitted when the session ends.